**How do I clear the domain that setup saved on a Helm MCP tunnel install, and is it risky?**

For a Claude Enterprise MCP tunnel on Helm whose server certificate is issued by the setup component, patch the install's Secret:

```bash
kubectl -n mcp-tunnel patch secret mcp-tunnel -p '{"data":{"tunnel-domain":null}}'
```

The risk is that new pods can't start from that moment until setup passes. Prepare your `helm upgrade` command with `--set setup.force=true` first, run the patch, and run the prepared command immediately. Argo CD users start a full sync with no `setup.force` instead. If your install has another name, use it in place of `mcp-tunnel`. On a research preview tunnel in claude.ai, these steps need release 3.0.0 or later.